The `/research-equity` command in the partner-built LSEG Financial Analytics Plugin, published in Anthropic's financial-services repository, specifies an output format for its equity research snapshot. It tells Claude to present the result as a structured research note. The note leads with an investment thesis summary of 1-2 sentences, and detailed supporting sections with tables come after it.